A startup error in a TypeScript Claude Agent SDK session can come from naming the same model as both primary and backup, since a fallback equal to `model` throws there. Valid backup values come in two shapes in either language: one model name, or several separated by commas, such as `"claude-opus-5,claude-sonnet-5"`, up to a chain cap. The one-model shape in Python is:

```python
options = ClaudeAgentOptions(
    model="claude-fable-5",
    fallback_model="claude-opus-5",
)
```

Python names the option `fallback_model`, and TypeScript names it `fallbackModel`.